Anthropic's Safety Cases API, which belongs to the Compliance API and is in beta, should be checked regularly for new Safety Cases so that your team can respond promptly. A Safety Case lists flagged messages and gives you 7 calendar days to respond. Safety Notices, Anthropic's messages about cases, are no substitute for that check. An open Safety Case gets no automatic reminder when it has no file in your Case bucket, the bucket in your own cloud account where Anthropic can write Safety Case files.